# Worked example: giving each route of a model router an advisor

A backend sends work to four Claude models and adds the advisor tool (`advisor_20260301`, beta header `advisor-tool-2026-03-01`) to its Messages API requests. The executor, set in the top-level `model`, does the task. The advisor, set in `model` inside the tool definition, gives it strategic guidance mid-generation. Each route needs a supported pair, because the API answers any other combination with a `400 invalid_request_error` that names both models.

| Route | Executor | What the executor is meant for | Advisor chosen |
| --- | --- | --- | --- |
| Ticket tagging | Claude Haiku 5.5 | High-volume, latency-sensitive tasks such as classification, extraction and routing | `claude-sonnet-5-6` |
| General assistant | Claude Sonnet 5.6 | The best combination of speed and intelligence | `claude-opus-5-6` |
| Repository refactoring | Claude Opus 5.6 | Long-running agentic coding and knowledge work | `claude-fable-5-1` |
| Research planning | Claude Fable 5.2 | Demanding reasoning and long-horizon agentic work, as is Claude Mythos 5.2 | `claude-mythos-5-2` |

The general assistant route sends these fields:

```json
{
  "model": "claude-sonnet-5-6",
  "tools": [
    {"type": "advisor_20260301", "name": "advisor", "model": "claude-opus-5-6"}
  ]
}
```

Order matters here. With Opus 5.6 as executor and `claude-sonnet-5-6` in the tool, the request is rejected.

Sonnet 5.6 had ten candidates: Mythos and Fable at versions 5.2, 5.1 and 5, then Opus 5.6, 5.5 and 5, and finally `claude-sonnet-5-6` itself. The research route had two, since a Fable 5.2 or Mythos 5.2 executor takes only `claude-mythos-5-2` or `claude-fable-5-2`.

Covered Models such as Claude Opus 5.6 require 30-day data retention, even as advisor, unless the organization qualifies to use them with zero data retention. Claude Opus 5.5 is not a Covered Model and can advise the same executors.